# Decision guide: changing how a Claude Managed Agents agent behaves

In Claude Managed Agents (beta), an agent is a stored, versioned configuration, and a session is a run that references it. The right way to make a change depends on its scope and on how the agent is managed.

**The change is to the agent itself, and the agent is managed through the API.** Send `POST /v1/agents/{id}` and do not create a second agent. An update that changes the agent raises its version. Sessions already running stay on their pinned version. New sessions receive the latest one, unless they pin with `{type: "agent", id, version}`.

**The change is to the agent itself, and the agent is managed with `ant apply`.** This CLI command syncs an agent from a version-controlled file. Edit that file and run `ant apply` again. Avoid `POST /v1/agents/{id}` here, because any update made outside the files causes the next `ant apply` to refuse to run.

**One running session needs different `tools` or `mcp_servers`.** Call `sessions.update()`. The agent object is left untouched.

**A session needs `vault_ids`.** Supply them when creating the session. Creation is the only point at which they attach, so `sessions.update()` cannot add them later.

**A single session needs its own `model`, `system` or `tools`.** Use the mechanism for overriding agent configuration for a session. Putting these names at the top level of `sessions.create()` is wrong, since they are `agents.create()` fields.

| Scope | Route |
|---|---|
| Agent, API-managed | `POST /v1/agents/{id}` |
| Agent, file-managed | Edit the file, re-run `ant apply` |
| Running session: `tools`, `mcp_servers` | `sessions.update()` |
| `vault_ids` | Session creation only |